Dario modelled his shared meeting-notes prototype on Zoom's sample text editor, and he is about to release it to customers. He wonders whether anything carried over from the sample should change first.

One thing should. Zoom's texteditor sample app, at github.com/zoom/zoomapps-texteditor-vuejs, uses public Y.js signaling servers. The Collaborate mode guide in the Zoom plugin for Claude, published in Anthropic's knowledge-work-plugins repository, notes this and says: "For production, host your own signaling server." Y.js is the library behind the guide's CRDT pattern for conflict-free collaborative editing, and in that pattern the server's address goes in the `signaling` option of the `WebrtcProvider` from `y-webrtc`:

```javascript
const provider = new WebrtcProvider(meetingUUID.meetingUUID, ydoc, {
  signaling: ['wss://your-signaling-server.com']
});
```

Dario would host a signaling server and put its URL in place of the placeholder. Here `ydoc` is the app's `Y.Doc`, and `meetingUUID` is the result of `zoomSdk.getMeetingUUID()`.